# Briefing: what Terraform knows about an Anthropic MCP tunnel

**Subject.** `anthropic_beta_tunnel` is a data source in the Anthropic Terraform provider, whose official source address is `anthropics/anthropic`. The provider is in public beta, and breaking changes may require updates to a configuration. The data source stands for an MCP tunnel, the mechanism that allows Anthropic to reach MCP servers located inside a private network.

**Lifecycle information.** Two read-only attributes give the tunnel's dates as RFC 3339 datetime strings. `created_at` tells when the tunnel was created. `archived_at` tells when it was archived, and a null value there means that the tunnel is not archived.

**Naming.** The read-only `display_name` attribute carries a name meant for people. It can be 1-255 characters long, and it is null if unset, so a configuration that reads it should allow for an empty result.

**What Terraform does not hold.** The tunnel's token is missing from the list of attributes. Because `anthropic_beta_tunnel` has no attribute for it, Terraform does not store the token. Anyone who needs it has to obtain it from the Console or the API.

**In practice.** A configuration can use this data source to learn when a tunnel was created, whether it has been archived and what it is called, while the token comes from outside Terraform.